Three things follow from disabling the Compliance API in Claude Console. Events captured earlier stay in place. Activity that goes unrecorded during the off period is lost for good. Recording picks up again once the API is re-enabled. The option exists for a standalone Claude Console organization, meaning one without a parent organization, as long as it lacks Enterprise Frontier Safeguards, and an organization admin exercises it with the **Compliance API** toggle.